# Troubleshooting a port from the Claude Agent SDK to Claude Managed Agents

Several gaps in a port trace back to one difference. Both products have agents, tools and sessions, yet the Agent SDK ran in a process you operated and Claude Managed Agents (beta, `managed-agents-2026-04-01`) runs in Anthropic's infrastructure. Each SDK setting needs its API-side equivalent, so check for settings that were never mapped.

**The agent lacks the project files it used to read.**
In the SDK, `cwd` and `add_dirs` (TypeScript: `additionalDirectories`) pointed at local paths. Managed Agents takes files as session resources instead. Upload or mount the files that the agent needs.

**Guidance from `CLAUDE.md` is missing.**
The `CLAUDE.md` hierarchy and `system_prompt` (TypeScript: `systemPrompt`) are both superseded by one `system` string on the agent. Check that the string contains the guidance. In C# and Go the field is `System`, and in Ruby it is `system_`.

**An MCP server is declared but has no credentials.**
The SDK let you configure and authenticate servers in one spot, `mcp_servers` (TypeScript: `mcpServers`). Declaring the server on the Managed Agents agent is only half of the equivalent. Credentials are provided through a vault on the session.

**A tool call is paused.**
Approval logic that used `permission_mode` or `can_use_tool` (TypeScript: `permissionMode`, `canUseTool`) now lives in each tool's `permission_policy`, valued `always_allow`, `always_ask` or `auto`. Java and PHP name the field `permissionPolicy`, and C# and Go use `PermissionPolicy`. For a call awaiting your approval, send a `user.tool_confirmation` event from your client.